An engineer at a shipment-tracking startup wants customers' agents to sign in to the startup's MCP server as themselves. She needs to know whether she can try this today and whether the token format follows a public specification.

The feature is workload authorization grants for Claude Managed Agents: signed, short-lived JWTs that identify an agent and that her OAuth server exchanges for access tokens. It is in beta on the Claude API, under the beta header `managed-agents-2026-04-01`. Access is granted on request, so before testing her server she fills in the Request access form at `https://claude.com/form/workload-authorization-grants`.

For the format, Anthropic builds on the IETF Workload Authorization Grant draft specification, named `draft-carleton-workload-authz-grant` and published at `https://datatracker.ietf.org/doc/draft-carleton-workload-authz-grant/`.